`MessageParam` and `ToolUnionParam` are exceptions to the usual two-call way of rebuilding Anthropic Go SDK parameters from raw JSON, which is `UnmarshalJSON` followed by `param.SetJSON`. A single value of either type is itself a union, so skip `UnmarshalJSON`. Should that method fill a variant, the SDK sends the variant and not your raw JSON. Calling only `param.SetJSON` (SDK v1.20.0 or later) avoids this.

```go
var msg anthropic.MessageParam
param.SetJSON(raw, &msg) // no UnmarshalJSON call
```